A branch, a git tag or a commit hash can each identify the Anthropic Go SDK version that the `ant` Claude Platform CLI is linked against. That value takes the place of `version` after the `@` sign in a repository address. When the SDK is already on disk as a local copy, a file path is given instead. Both cases go through `./scripts/link` in anthropics/anthropic-cli:

```sh
$ ./scripts/link ../path/to/anthropic-go
$ ./scripts/link github.com/org/repo@version
```